**Q: Haiku 5.5 has a million-token window, so Claude Code won't compact my conversation until about 1M, right?**

That isn't the default. A Haiku 5.5 session in Claude Code compacts near 400K tokens, or later in some cases, well before the window is full.

If you want compaction to happen sooner, give the model a smaller auto-compact window, which is the fill level at which Claude Code compacts the conversation. While your session is on Haiku 5.5, run:

```text
/autocompact 200k
```

The command saves that size for the current model. An earlier threshold can matter on Haiku 5.5 because a request with a prompt longer than 100K tokens costs more per token.